Remote control and Scheduled tasks are Claude Enterprise settings that a helpdesk checks at two levels, the organization setting and the member's role. Remote control is the one to inspect when an employee can't use their computer from web or mobile, along with whether Require Trusted Devices needs them to verify the device. Scheduled tasks is the one to inspect when an employee can't create a scheduled task. Both checks support unified Claude, the merged chat and Cowork experience.